`transcript-reader` is one of three isolation tiers in the Earnings Reviewer managed-agent template, part of Anthropic's `anthropics/financial-services` repository. It is the only tier that touches untrusted documents, which in this template means transcripts and press releases. Its tools are limited to `Read` and `Grep`, and it has no connectors. What it returns is JSON that is capped in length and validated against a schema.